An agent in a self-hosted Claude Managed Agents session may run normally yet find nothing at `/mnt/memory/<store-name>/`, with none of its memory syncing back to Anthropic. This happens when the `ant` CLI worker executes the session, because mounting memory stores is something it doesn't do. The fix splits the roles. Polling stays on the host with `ant beta:worker poll --on-work`, while each session's sandbox runs the SDK worker through `EnvironmentWorker.handle_item()`.